Diego's migration pipeline runs Claude Code headlessly, and the helpers it launches sometimes launch helpers of their own. He wants to draw a tree of who started whom, and so far he has asked each helper to print its parent's name, which is unreliable.

The `stream-json` output of `claude -p` can supply the structure. With `--forward-subagent-text` or `CLAUDE_CODE_FORWARD_SUBAGENT_TEXT` enabled, Claude Code forwards messages from subagents at every nesting depth. That covers subagents spawned with the Agent tool and those started as a forked skill, meaning a skill that runs in a subagent.

A nested subagent's messages carry, in `parent_tool_use_id`, the ID of the Agent or Skill tool call that started it. Following those IDs rebuilds the full tree. Messages of subagents that a forked skill spawns, and of forked skills started inside a subagent or another forked skill, need Claude Code v2.1.275 or later.